Platform lead Adaeze wants one script to build every isolated working copy that Claude Code makes for her team. She assumed she would have to wrap the launch command, then realized that copies also appear in the middle of sessions.

The WorktreeCreate hook covers this. It runs when Claude Code creates a worktree, meaning an isolated working copy, in cases such as these:

- a session starts with `claude --worktree`
- Claude makes a worktree and switches into it using the `EnterWorktree` tool
- a subagent is set to `isolation: "worktree"`
- a workflow gives an agent its own worktree
- a background session is isolated in its own worktree
- `claude remote-control` in `worktree` mode starts a session

Two exceptions apply. The hook doesn't fire for `git worktree add` run through Bash, and a plugin's hook doesn't fire when launching with both `--worktree` and `--tmux`.